An appealing gift suggestion is wasted if it costs more than the shopper plans to spend. The way to avoid that is to name a spending limit before the ideas arrive. A phrase such as "$15-20 per item" or "$50 per person" is enough, and when Claude is told the budget at the outset it filters what it proposes to fit that amount.